`createLineChart` and `createBarChart`, the line and bar chart patterns in the build-dashboard skill of Anthropic's data plugin (knowledge-work-plugins GitHub repository), open their Chart.js `options` object the same way. Each sets `responsive` to `true` and `maintainAspectRatio` to `false` before moving on to chart-specific settings such as `interaction` for the line chart or `indexAxis` for the bar chart.

```javascript
options: {
    responsive: true,
    maintainAspectRatio: false,
```